`oneOf`, `anyOf`, and `allOf` cause a custom tool's `input_schema` to be rejected in Claude Managed Agents (beta) when they stand at the top level of the schema. Keywords that MCP servers commonly emit, such as `additionalProperties` and `title`, are accepted, so they can stay when an MCP tool is declared as a custom tool. The following schema carries both accepted keywords and has no top-level combination keyword:

```json
{
  "type": "object",
  "title": "OrderLookup",
  "properties": {
    "order_id": { "type": "string" }
  },
  "required": ["order_id"],
  "additionalProperties": false
}
```